**Your account and Anthropic's record: the two halves of customer-owned storage**

Customer-owned storage on Amazon S3, offered through the Enterprise Frontier Safeguards (EFS) beta, is easier to reason about once you separate what exists in your cloud account from what exists at Anthropic.

On your side are the bucket that receives a workspace's Sealed Safety Data, its encryption key, and a set of roles. The roles are how Anthropic gains access to the bucket, and you create them yourself. One step comes ahead of all three: your cloud organization's policies must be updated to allow access from select external accounts. The bucket and key come next, and the roles after them.

On Anthropic's side is a record of the bucket, which the Admin API calls an External Storage. The name invites confusion, so keep the distinction firm: the External Storage describes the bucket, while the bucket remains a resource in your account.

Two tools join the halves. The Claude Console connects the bucket and tests it. The Admin API can register, check and attach the bucket, which suits a scripted setup or an organization with many workspaces. The API route still passes through the Console once, because an Organization Admin gets the setup file there.

The platform you run on decides where the process opens. Customers on Claude Platform on AWS first follow the EFS setup for that platform and use the customer-owned storage steps for the bucket. Customers on Claude Models on Google Cloud (Anthropic managed) start from a different EFS setup procedure, written for that platform.